An esports league is designing a tournament-scheduling assistant on Claude Opus 5.5 that partners will host on various clouds. The developer wants cheap answers for simple brackets and fuller work for tangled ones, and must decide between the Messages API and Managed Agents.

The effort parameter supplies that control over how many tokens Claude spends. The Messages API is the portable choice: every cloud platform lists effort for it, set with `output_config.effort` on the request, and Claude Opus 5.5 is on each of those lists.

Managed Agents effort, set as `effort` on the agent's model object or in a session's model override, has narrower reach. Four platforms do not list it: Amazon Bedrock (bedrock-runtime), Claude Models on Google Cloud (Google managed), Microsoft Foundry (hosted on Anthropic) and Microsoft Foundry (hosted on Azure). Amazon Bedrock, Claude Platform on AWS and Claude Models on Google Cloud (Anthropic managed) do.